**Thinking summaries from Claude Opus 5.6 are for display only**

Thinking summaries are what Claude Opus 5.6 returns when the `display` field of `thinking` is `"summarized"` or `"updates"` (beta). They aren't the model's original wording, so showing them to people is their only intended use. To present them, walk through the Messages API response in order and render each `text` block and each `thinking` block that isn't empty.